Does anything in your Google Cloud project automatically clean up buckets, grants, or custom roles? If so, it doesn't meet the prerequisites for a customer-owned Google Cloud Storage bucket under Enterprise Frontier Safeguards, which is in beta, because the project must be free of such automation. Once the project is settled, check your tooling. The setup calls for the Google Cloud CLI along with Terraform at version 1.9 or newer.